"Make a 90-second story that opens on the strongest line" is an instruction that a user could give Claude about uploaded interview footage. Two more of the same kind are "Cut a vertical version with captions" and "Find every answer about pricing." Together they cover building a timed story, reformatting a cut and searching the interview answers by topic. All three are the example requests printed in the Claude marketplace listing for the Eddie AI plugin.